The Python SMS chatbot in the Claude Cookbook "Tool choice" notebook (published May 15, 2024) ran on `claude-haiku-5-5` with `tool_choice={"type": "any"}`, which requires a tool call but lets Claude pick the tool. Given "I need help looking up an order", Claude Haiku 5.5 called `send_text_to_user` to ask for a username. Given the same request with "My username is jenny76" added, it called the lookup tool `get_customer_info`. Its system prompt barred that lookup until a username was provided. Claude Opus 5.5, Claude Sonnet 5.5, and Claude Fable 5.1 reject this forced setting with a 400.